The tunnel token and the server certificate are the two rotation targets in an MCP tunnel on Claude Platform (research preview). Under normal conditions both are rotated on a regular schedule. If compromise is suspected, both are rotated immediately, without waiting for the scheduled date. For tracking expiry dates and responding to a compromise, Claude Enterprise has steps of its own.